**I assumed a finished background call needs `"status": "done"` or similar, with a fresh ID. Is that how Claude's async tools work?**

No on both counts. With async tools on the Messages API, the final result is a second `tool_result` block that reuses the `tool_use_id` of the call you first answered with `status: "running"`. In Anthropic's Python loop, success carries the output and omits `status`. An error sets `"failed"`:

```python
error = future.exception()  # future: the call's background work
if error is None:
    result = {"type": "tool_result", "tool_use_id": tool_use_id, "content": future.result()}
else:
    result = {"type": "tool_result", "tool_use_id": tool_use_id,
              "content": f"{package}: {type(error).__name__}: {error}", "status": "failed"}
```

The failure text names the work, the error type and the message. That loop, which calls `claude-opus-5-6`, repeats the package name because doing so can help Claude tell calls apart. Don't add `is_error`: a block can't have both it and `status`.